**Decision guide: closing the month with /close-month**

In Anthropic's Claude for Small Business, asking "close September" or typing `/close-month` starts the month-end close. Claude checks the books against every place money moves (sales settlements, card spend, and payroll), flags mismatches at the level of single transactions, writes a P&L (profit and loss statement) in plain English, and prepares a close packet for the accountant. How the data reaches Claude depends on the business's setup.

**If your finance tools have connectors,** link them. The workflow supports 14: Expensify, Google Drive, Gusto, MYOB, NetSuite, PayPal, Intuit QuickBooks, Ramp, Shopify, Square, Stripe, Xero, Zapier, and Zoho Books.

**If you have statements as files,** upload your bank and processor statements, and Claude closes from those.

**If an account never reconciles cleanly because your POS (point-of-sale system) has no connector,** ask "connect my POS" or type `/build-connector`. Claude reaches the system through Zapier or builds a connector.

**If your bookkeeper makes an adjustment by hand,** ask "make this part of the close" or type `/build-agent`. The adjustment becomes a saved step in next month's close.

Partner statements in Anthropic's announcement describe three of the finance connectors. Expensify is said to code and match transactions the moment they hit and to catch anything outside policy. Xero is described as a real-time source of truth on the owner's numbers inside the conversation. Stripe is said to help owners delegate work such as monitoring cash flow and following up on invoices while they stay in control of every decision.